`@$1` joins two features of Claude Code slash commands: the `@` syntax for referencing a file and the positional argument `$1`, which is the first value given after the command name. Written together, they reference whichever file path the user passes. Two examples in the command-development skill of the plugin-dev plugin (anthropics/claude-plugins-official) use it. The first line below comes from `/document` and the second from `/compare-files`:

```markdown
Generate comprehensive documentation for @$1
```

```markdown
Compare @$1 with @$2
```